**Questions from a developer who knows the Claude API but is new to its Terraform provider**

*My JSON request body already describes the agent. Can it be pasted into HCL?*

It can't be relied on, because the official `anthropics/anthropic` provider (in beta, so breaking changes are expected) uses different shapes. An object that the API tags with a `type` field becomes an object keyed by that type: `{"type": "auto"}` turns into `{ auto = {} }`.

*How do individual tools get switched off?*

Each entry in the agent toolset's `configs` list uses the tool's name as its key:

```hcl
resource "anthropic_beta_agent" "assistant" {
  name  = "Coding Assistant"
  model = { id = "claude-opus-5-6" }
  tools = [{
    agent_toolset_20260401 = {
      default_config = { permission_policy = { auto = {} } }
      configs = [
        { web_fetch = { enabled = false } },
        { web_search = { enabled = false } },
      ]
    }
  }]
}
```

*Does the `auto` permission policy mean every call runs unattended?*

No. Under `auto`, a tool call may pause and wait for your client to approve or deny it, so the client has to be able to answer.

*What does a cloud environment with restricted network access look like?*

```hcl
resource "anthropic_beta_environment" "dev" {
  name   = "my-dev-env"
  config = { cloud = { networking = { limited = {} } } }
}
```

Leave out `allowed_hosts`, `allow_package_managers` and `allow_mcp_servers` unless the job requires one of them.

*Which resource starts a Managed Agents session?*

None does. Sessions are started by your application, or by a deployment running on its schedule. Export the IDs that a session needs:

```hcl
output "agent_id" { value = anthropic_beta_agent.assistant.id }
output "environment_id" { value = anthropic_beta_environment.dev.id }
```